A logistics company's engineering manager has finished analysing an old order system and now faces a steering committee that wants one document to approve. The code-modernization plugin for Claude Code, in the anthropics/claude-plugins-official repository, produces that document with its modernize-brief command. The command's arguments are:

```
<system> [target-stack]
```

Claude synthesizes everything in `analysis/$system/`, where `$system` is the system's name, into `analysis/$system/MODERNIZATION_BRIEF.md`. This Modernization Brief is a phased plan with two audiences: the committee approves it, and the plugin's build commands execute against it.

The manager may leave the target stack blank. Claude then uses the target in `analysis/$system/INTENT.md`, the file that records what the person wants. If no target is found there, Claude recommends one from the assessment.